**"How to make SQL queries with Claude" (Claude Cookbook)**

"How to make SQL queries with Claude" is a Python notebook in the Claude Cookbook, written by Alex Albert and published on March 3, 2024. It demonstrates text-to-SQL, meaning the translation of a plain-language question into a SQL query. The notebook creates a small SQLite test database of employees, sends that table's schema and a question to Claude (model `claude-opus-5-5`) through the Anthropic Python SDK, and then runs the returned query against the database to print the matching rows.